**I'm writing a pre-flight check for session and deployment configs. What rule should it enforce on `resources` when the target environment is self-hosted?**

Allow `memory_store` and block everything else. For Claude Managed Agents, `memory_store` is the only resource type that a `self_hosted` environment accepts, and deployments that target such an environment follow the same rule as sessions. A `file` or `github_repository` entry produces a 400 with this message:

```
Environment env_... is a self-hosted environment. `resources` are not supported with self-hosted environments.
```

The wording sounds broader than the rule, since memory stores do pass. Your check should add a platform condition, though: on Claude Platform on AWS and on Claude Models on Google Cloud (Anthropic managed), self-hosted sessions can't have memory stores either. For files and repositories, pass pointers through `sessions.create(metadata={...})` and fetch them in your orchestrator.